Data leaks and altered code are still possible in an isolated Claude Code session, whichever approach is used. Network access gives a session a way to leak whatever data Claude is able to read, and write access to the project directory lets it modify the code there. One approach carries a further warning: someone who controls which commands Claude runs, by way of a malicious repository for instance, can bypass the built-in sandboxed Bash tool.